**My computer use script does one screenshot and ends**

Hi all, first project on the Claude API! I declared `computer_toolset_20260801`, sent a task, got a `screenshot` call, ran it, and that was it. How do I keep things going, and how do I know when to quit?

**Answer:** You need an agent loop, the code that repeats the exchange with the API. On each pass, take the computer tool calls from Claude's response, run them through your action handlers (the functions that capture the screen, click and type), and send the `tool_result` blocks back to Claude. Then process the next response the same way. The loop ends when Claude returns no member tool calls, meaning no `tool_use` blocks with `"toolset_name": "computer"`. Your script stopped before sending the first result back.